Losing a file's whole contents is a possible result of a Python `str_replace` handler for the Claude API's text editor tool (`str_replace_based_edit_tool`). It happens when invalid Unicode causes an error at the moment the edited text is being written. The remedy is to have Python put `?` where the invalid Unicode is, so that the write doesn't fail on it.

```python
new_content = content.replace(old_text, new_text)
with open(file_path, "w", encoding="utf-8", errors="replace") as f:
    f.write(new_content)
```

The setting responsible is `errors="replace"` on the `open` call used for writing.